**`package-lock.json` rules for a Claude plugin directory plugin**

`package-lock.json` must be committed when a Verified organization pins an MCP server's npm packages with a lockfile for the Claude plugin directory. It takes every package, development packages included, from the public npm registry with one sha512 hash, stays under 2 MiB, and has no Git conflict marks. It is also the only lockfile, in version 2 or 3, and matches `package.json`, with no `workspaces`, `bundleDependencies`, `node_modules`, or settings file such as `.npmrc` beside it.